The `version` setting determines which version of an Agent Skill an API request runs. In production, it should be pinned to a specific version for each Skill. When `version` is omitted, requests use the latest version. That default has a direct consequence: as soon as anyone in the workspace uploads a new version, production agents start running it immediately.